**Exemption tables in `check_workflow_hardening.py`**

`.github/scripts/check_workflow_hardening.py` in the anthropics/claude-code-action repository holds exemption tables for the workflow hardening check. A job that cannot use the egress-firewall runner (`ubuntu-24.04-firewall`) or auto permission mode (`--permission-mode auto`) is added to the matching table with the reason. A job listed in `EXEMPT_FROM_AUTO_MODE` must set no permission mode at all. The repository's CLAUDE.md adds three rules: do not skip or weaken the check, keep each workflow's `permissions:` block minimal, and never print tokens or environment variables in workflow logs.